A frontend developer tidying her editor in VS Code closes a row of tabs and realizes that one of them was her Claude Code conversation about a tricky CSS bug. She wants that tab back right away.

The Claude Code VS Code extension has a shortcut for this. Claude Code 2.1.139, dated May 11, 2026, let VS Code users press Cmd/Ctrl+Shift+T to reopen the most recently closed session tab. She presses the combination and the session tab that she closed last returns. The shortcut was made configurable through this setting:

```
claudeCode.enableReopenClosedSessionShortcut
```

If the keys do nothing for her, or if she wants to change whether the extension uses them, that setting is the place to look. The shortcut was released for the VS Code extension specifically.